# On-call runbook: Claude Opus 5.6 returns 400 on every call

A 400 `invalid_request_error` from the Claude API is not retryable, so work through these steps before resending.

**Step 1: read the message for a retention error.** The text is "In order to access this model, your organization or workspace must have data retention enabled." It appears when the organization or workspace is set to zero data retention (ZDR) or to any retention below 30 days. Editing the payload will not clear it.

- Claude Opus 5.6 returns it unless Anthropic has authorized the organization to use this model with ZDR. On a cloud platform, 30-day retention may need to be turned on.
- Fable 5/5.1/5.2 and Mythos 5/5.1/5.2 return it for all requests under those settings, even perfectly valid ones. ZDR is possible only with Anthropic's express authorization.
- Claude Opus 5.5 and Claude Sonnet 5.6 have no such requirement, so their success in the same workspace does not show that retention is sufficient.

**Step 2: look for `speed: "fast"`.** Claude Opus 5.6 and Claude Sonnet 5.6 reject it unless the Fast Mode page lists it for the platform you call. Remove the field if the platform is not listed.

**Step 3: inspect `tools` for `computer_20251124`.** Claude Opus 5.6 and Claude Sonnet 5.6 do not support this computer-use tool type, and that includes Amazon Bedrock. The message has the form `'<model>' does not support tool types: computer_20251124.` Replace the entry:

```json
{"type": "computer_toolset_20260801"}
```

Rolling back one version does not always avoid step 3. Claude Opus 5.5 rejects the old type on the Claude API, and Claude Sonnet 5.5 rejects it on the Claude API and Google Cloud. Amazon Bedrock still accepts it for Claude Sonnet 5.5.